`tool_result` content in Anthropic's beta browser and computer toolsets (Python and TypeScript SDKs) is built by the SDK at the end of a fixed sequence. First, Claude's tool call meets the checks that the developer configured, such as a URL policy for `navigate` or an approval callback. Only a call that passes goes on to the driver, the developer-supplied code that operates the browser or desktop. The SDK then takes what the driver returns and builds the `tool_result` from it.